Between two tutoring sessions, Renaud has a gap of about a quarter of an hour. He is a freelance language tutor with only the last step of Teaching AI Fluency left on Claude Academy, and he is unsure whether to start it now or save it for the weekend.

The course quiz for Teaching AI Fluency is listed as taking 9 minutes, so by that figure it fits into his 15-minute break. The quiz has 12 questions, which works out to about 45 seconds each at the listed pace. They revisit how to teach the 4Ds, the Delegation-Diligence and Description-Discernment loops, and the course's assessment and assignment strategies. Renaud needs 80% or higher to pass, and passing adds the completion badge to his Claude Academy account.